**The `WebSearch` tool in the Claude Agent SDK**

`WebSearch` is the tool that adds web search capability to an agent built with the Claude Agent SDK. To use it in Python, add its name to `allowed_tools` in `ClaudeAgentOptions`, next to tools such as `Read` and `Glob`:

```python
options = ClaudeAgentOptions(
    allowed_tools=["Read", "Glob", "WebSearch"], permission_mode="acceptEdits"
)
```

Here `allowed_tools` pre-approves the three tools, and `"acceptEdits"` auto-approves file edits. The list does not restrict the agent, which can still call other tools subject to the permission mode. In TypeScript the matching fields are `allowedTools` and `permissionMode`.